Status codes 502, 503, 504 and 529 share one rule in the Compliance API: they are transient, so the client retries with exponential backoff, lengthening the wait between attempts. An `x-should-retry` response header set to `false` cancels the retry. The rule also has three exceptions with handling of their own: local sessions (those that run on users' machines) being temporarily unavailable, a delete not run, and Security posture errors.